Ending Claude's connection to QuickBooks is possible whenever the user wants. On the Plugins page (claude.ai/plugins), the "..." button for the "Intuit QuickBooks" entry leads to "Disconnect." That control belongs to the Intuit QuickBooks plugin in Claude, where the decision about what gets shared with Claude also rests with the user. Questions about Intuit's own handling of the data are covered in Intuit's privacy statement (https://www.intuit.com/privacy/statement/).